After three weekends of work, an independent developer has finished an extension that helps Claude work with his invoicing tool, and he wants other people to be able to get it. His habit from open-source projects is to fork the repository and propose the addition there.

For anthropics/claude-plugins-official, that route goes nowhere. The repository's README tells third-party developers not to open a pull request, because pull requests to it are not monitored. All plugins are now submitted at claude.ai/directory/manage, and a third-party author manages the plugin from that same page afterwards. Plugins accepted there are served across Claude products. The README gives a second reason to skip the pull request: the repository's `marketplace.json` listing is being reduced to Anthropic's own plugins. He should go to https://claude.ai/directory/manage and submit the plugin there.